**Is the scVI-Tools thing for Claude a bunch of separate add-ons I have to install one by one?**

No, you install one item. The scVI-Tools skill bundle is a single skill for Claude, and it gives comprehensive access to deep learning-based single-cell analysis built on scvi-tools and the scVerse ecosystem. The word "bundle" reflects how much ground that one skill covers: batch integration, cell type annotation, spatial transcriptomics deconvolution, chromatin accessibility analysis, multimodal data integration and perturbation analysis. It comes as one ZIP file, which you either unzip into the skills folder that Claude Code reads or upload in Claude.ai.